**jdtls-lsp: installing the server on macOS**

The jdtls-lsp plugin for Claude Code relies on Eclipse JDT.LS, a Java language server. On macOS, that server is installed through the Homebrew package manager with a single command:

```bash
brew install jdtls
```

The Homebrew package is named `jdtls`, without the `-lsp` suffix that the plugin's own name carries. The plugin also requires Java 17 or later, as a JDK and not just a JRE.